Priya maintains a payments service that pulls in dozens of open-source libraries. She does most of her coding with Claude Code and wants it to draw on real security data about those libraries, the third-party packages known as dependencies, when she asks whether they are safe.

The Sonatype Guide plugin, listed in the Claude marketplace, is built for this. It connects Claude Code to Sonatype's software supply chain intelligence platform, and its purpose is dependency security analysis. The link between the two runs over MCP: the plugin is described as the "Sonatype Guide MCP server for software supply chain intelligence and dependency security analysis."

For Priya, setup means installing Sonatype Guide from its marketplace listing and supplying an API token from guide.sonatype.com. Claude Code can then reach Sonatype's platform when she asks about the packages in her service.